**Turning Claude on or off in all Slack channels on the Team plan**

A Team plan organization can usually control Claude in the channels of all its connected Slack workspaces from one place. A workspace that was turned off individually stays off whatever this control says. In Claude Tag admin settings, go to **Claude's access > Channels > Slack** and look at the top of the **General** tab for the switch named **Respond in channels**.